Listing the versions of an eligibility list is a beta capability of the Claude API, available to Anthropic-approved platforms through `GET /v1/user_profiles/eligibility_lists`. The documented call identifies its API version as `2026-10-21` in the `anthropic-version` header, and it may optionally include `anthropic-workspace-id`. The beta value it sends for this List Eligibility Lists endpoint is `platform-efs-attestation-2026-11-05`, placed in the `anthropic-beta` header.